**Our scripts are inconsistent: some send `API_KEY`, some `api_key`, and an older one uses `api-key`. How many of these do I need to list for redaction in the self-hosted Agent Proxy?**

Two. Header names and query parameter names in the proxy's redact and strip settings match regardless of letter case, so `api_key` also covers `API_KEY`. A different spelling is another matter: the underscore and hyphen forms are separate names, and each spelling your tools send must be in the list, or its value reaches the check sent to Anthropic.

```
SELF_HOSTED_AGENT_PROXY_REDACT_QUERY_KEYS=api_key,api-key
```